**`database/emails.db` in the email-agent demo**

`database/emails.db` is the SQLite database file in which the email-agent demo of the anthropics/claude-agent-sdk-demos repository stores its emails. Migrations, the SQL files that evolve the database schema, are applied to this file. The SQLite CLI takes the path as its argument, and Bun or TypeScript code opens it before executing a migration:

```typescript
import { Database } from "bun:sqlite";

const db = new Database("database/emails.db");
```